Reviewing individual user actions, raw activity events or conversation content is governance and auditing work, and Anthropic handles it through the Compliance API rather than its product analytics APIs. Someone who wants to look at Claude engagement and adoption figures without writing API calls can open claude.ai/analytics/activity, which is the Analytics dashboard in claude.ai.